A roughly 6x rise in completion rates was among the customer results Anthropic reported on May 19, 2026 for Claude Managed Agents. The agents involved handle complex legal work, for example document creation and long-form drafting, and they carry lessons like tool-specific patterns and filetype workarounds from one session to the next by means of dreaming, a feature that refines memory between sessions. The figure comes from tests run by the company using those agents, Harvey.